**A founder who does all the selling**

Marcus runs a small staffing firm and handles sales alone. He finds leads, writes the emails, gets ready for calls and tracks open deals, and he wants a ready-made starting point instead of explaining each chore from scratch.

The Sales plugin for Claude Cowork covers that range. It helps users prospect, craft outreach, build deal strategy, prep for calls, manage their pipeline and write personalized messaging. It ships with `/pipeline-review` and other forecast-hygiene skills, already structured to score opportunities and call out risk.

Marcus adds the plugin, then runs `/pipeline-review` in Cowork on his open deals. The shipped skills are a starting point that he can customize with his own practices. Where an admin manages plugins, the Sales plugin may not be available yet, and a plain pipeline review prompt works without it.